# Troubleshooting: gateway errors on Auto mode review requests in Claude Desktop

**Applies to:** Claude Desktop on an LLM gateway, in sessions that ask the model provider to review Auto mode actions, before Claude Code's built-in safety check ends on February 16, 2027.

**Symptom:** Some gateway errors only produce a card or notice, while others make every Auto mode turn fail.

**Cause:** The status code, and for two codes a response header, decides whether the session can fall back to the built-in check.

| Response to the request that asks for the review | Result |
| - | - |
| `400`, `403`, `422` | The built-in check takes over if the request succeeds when resent without asking for the review |
| `500` or `502` with no `request-id` header | Same fallback, on the same condition |
| `500` or `502` with a `request-id` header | Treated as the provider's own error; no such resend, and the turn fails |
| Other errors, such as `401`, `404`, `413` | No such resend, and the turn fails |

Two cases without an error also hand the review to the built-in check: no result comes back, or the provider answers that it doesn't run the review or has turned it off.

**Exception:** If Anthropic ended the built-in check early for your organization, Code sessions don't fall back when no result comes back or when the gateway or provider refuses the request for the review.

**Confirming the case:** Ask the user to select **Continue** on any card that offers it, then immediately open **Help > Troubleshooting > Generate Diagnostic Report** and choose **Export to file**. The report won't help for a Code session on an SSH host, which doesn't write its Auto mode lines there.